**Does forcing a tool call affect how I redeem a fallback credit?**

*My extraction step sets `tool_choice` to `any`. Claude refused partway, and I'd planned to hand the partial answer to the fallback model along with the token.*

That plan won't work. With `tool_choice` set to `any` or `tool`, the fallback credit beta rejects a retry that has an appended assistant message:

```text
fallback_credit_token: the appended-assistant retry form is not available for requests with a forced tool_choice; resend the original request body (without the appended assistant message) to redeem this token.
```

Drop the assistant message and resend with the token. Keep `tool_choice` as it was, because the retry has to match the refused request. If server tools ran before the refusal, the resend is rejected too and the token is unredeemable.